A freelancer inherits a client's TypeScript web app, opens Claude Code, and types "improve this codebase". He watches file after file get opened while his token count climbs. All he really needed was a check on what users type into the sign-in form.

The wording of the request drives the cost. In Claude Code, vague requests trigger broad scanning, while specific requests let Claude work efficiently with minimal file reads. His goal fits into one precise line:

```text
add input validation to the login function in auth.ts
```

That prompt names the change, the function, and the file. Token costs scale with how much context Claude processes, so fewer file reads mean fewer tokens used. He can run `/usage` to check his current token usage.